A supplier has sued, and the chief executive asks the company's litigation counsel one question: how bad is it? The risk triage step of `/matter-intake`, a skill in the litigation-legal plugin of anthropics/claude-for-legal, structures the answer against the house's own calibration.

Severity and likelihood are each rated high, medium or low, using the bands defined in the plugin's config file, `~/.claude/plugins/config/claude-for-legal/litigation-legal/CLAUDE.md`. The matrix then turns those two ratings into a risk rating of high, medium, low or critical. Only the resulting rating has the critical level.

Triage also records a best-estimate range for damages exposure and any non-monetary exposure, such as an injunction, a consent decree, publicity or precedent. Counsel reviews the result, since the plugin's outputs are drafts and not legal conclusions.